**`webhook-timestamp` and the 5-minute freshness window (MCP Events)**

`webhook-timestamp` is the header giving the Unix time, in seconds, of a webhook request in the MCP Events extension (SEP-3415, created 2026-10-05). A receiver SHOULD reject any delivery whose `webhook-timestamp` is more than 5 minutes old. The sending server has a matching duty: each retry attempt MUST regenerate both the timestamp and the signature, so that retries are not turned away by the receiver's freshness window.